**Would pinning an older model get me a stable version of MCP tunnels?**

*Our app runs on `claude-sonnet-4-6`, which has been around a while. I figured MCP tunnels on Claude Platform would be past the preview stage there, even if they're still experimental on `claude-opus-5-6`.*

Model age makes no difference. MCP tunnels, which connect a Claude Platform workspace to private Model Context Protocol (MCP) servers, are in research preview on every model. `claude-sonnet-4-6`, `claude-opus-5-6` and `claude-haiku-5-5` all share that status, and no model offers the feature at a more mature stage.

The preview terms therefore apply whichever model you choose. Tunnels come "as-is", with no uptime, support or continuity commitment, and they depend on Cloudflare, which makes no availability commitment for the underlying transport. Anthropic may modify or discontinue them at any time.